**API key for Claude Platform on AWS, custom IAM policy. Is `CreateInference` all the principal needs?**

No. Besides the `aws-external-anthropic` API actions, a principal that authenticates with an API key needs three more permissions: `aws-external-anthropic:CallWithBearerToken`, `sts:GetWebIdentityToken` and `sts:TagGetWebIdentityToken`.

`CallWithBearerToken` is an authentication-layer action. It is route-less and doesn't bind to a workspace ARN, so grant it on `"Resource": "*"`. It can sit in the same statement as `ListWorkspaces`:

```json
{
  "Effect": "Allow",
  "Action": [
    "aws-external-anthropic:ListWorkspaces",
    "aws-external-anthropic:CallWithBearerToken",
    "sts:TagGetWebIdentityToken"
  ],
  "Resource": "*"
}
```

That statement covers two of the three. The policy still has to allow `sts:GetWebIdentityToken`, and without either STS action, requests fail with a 403 `permission_error`.